Two `registration_pending` errors in a row from the Claude Plugins API leave a choice between retrying and stopping. Retrying adds a version every time, so cap the attempts and honor `retry-after` between them. After stopping, members can be given an older working version through `served_version_id`; the server re-registers that version's skills, and the resulting pin cannot be undone. The repeated upload's response settles the choice: continue on `x-should-retry: true`, and send support the `request_id` on `x-should-retry: false`.